A freelance wedding planner spends most of her week on Zoom calls with florists, caterers and couples. She already drafts emails in Claude, and she wonders whether Claude could work with those calls too, so that she stops switching windows to remember who promised what.

The Claude marketplace lists a connector for this, called Zoom for Claude. Its listing sums up the purpose in one line: "Search, recap, and act on your Zoom meetings". Those three verbs match her needs: finding a past call, getting a recap of it, and doing something with what was said. To set it up, she opens the listing at https://claude.com/marketplace/plugins/zoom-for-claude and selects Add to Claude, a link that opens in a new tab.